**One shared domain list for both web tools?**

*I keep a single array, including `example.com/blog`, and assign it to `web_search` and `web_fetch` in Claude Managed Agents. Reasonable?*

Only if the array holds plain hostnames. `web_fetch` domains cannot carry a path, so `example.com/blog` is rejected there. `web_search` accepts a path suffix, as long as it contains no spaces and none of `?`, `#`, `$`, `,`, `|`, `^` or `!`. Even for search, plain hostnames are the preferred form, because the search provider matches a path entry as a URL pattern. If you need the path, split the lists:

```json
[
  { "type": "web_search", "name": "web_search", "enabled": true, "allowed_domains": ["example.com/blog"] },
  { "type": "web_fetch", "name": "web_fetch", "enabled": true, "allowed_domains": ["example.com"] }
]
```